A script that called Claude happily from a laptop after `ant auth login` needs a different approach once it moves into a CI (continuous integration) job. Signing in with the `ant` CLI is recommended for local development. CI jobs, and servers with an identity provider, should authenticate to the Claude API through Workload Identity Federation.